**We spent ages tuning our privacy patterns in Trellix. Do we have to rebuild them for Claude?**

You don't. The Trellix integration with the Claude Compliance API takes the customer-specific patterns and policies you defined for endpoint, server, and collaboration software and applies them to Claude as well. Trellix's Data Security Engine checks all chat content, artifacts, and responses against your customer-defined privacy policies, and the integration creates detection and audit events in Trellix Helix.

Be aware of where conversation content is available. The Compliance API exposes chats for Claude Enterprise, but it does not provide prompts and model responses for Claude Platform, where only activity feed events are available.